**Questions from a Non-Lawyer Using the commercial-legal Plugin**

These answers cover the vendor-agreement-review skill in Anthropic's claude-for-legal repository.

**Does my role change the memo?**
It changes the header. At Step 6, Claude is told to prepend the work-product header from `## Outputs` in `~/.claude/plugins/config/claude-for-legal/commercial-legal/CLAUDE.md`, and that header varies with the role recorded under `## Who's using this`.

**Why are the proposed redlines (marked-up edits) so small?**
The skill treats a redline as a negotiation artifact, not a rewrite, and calls for the smallest possible granularity. In its view, swapping out a whole clause is aggressive and tells the other side "we threw out your drafting." It also forces them to re-read everything in the clause and throws away wording that was fine.

**Do small edits look less thorough?**
The skill says the opposite. A struck word, an inserted phrase or a restructured subclause signals "we have specific asks" and is faster to read, understand and accept. A client given a surgical redline trusts that the draft was read carefully, and one given a wholesale replacement wonders whether it was read at all. Hence "When in doubt, smaller."

**What happens when I ask for a signature envelope?**
If your Role is Non-lawyer, Claude is to warn that signing binds the company to the whole agreement, ask whether an attorney has reviewed it, and wait for an explicit yes.

**What if no attorney has reviewed it?**
You get a 1-page brief listing the counterparty, contract value, issues found and their resolution, any risk the lawyer accepted, and questions to ask before the envelope goes out. For a referral, contact the state bar (US), the SRA/Bar Standards Board (England & Wales), the Law Society (Scotland, NI, Ireland, Canada, Australia) or your jurisdiction's equivalent.